`title` labels a session in Claude Managed Agents (beta `managed-agents-2026-04-01`). It is a string at the top level of the `POST /v1/sessions` body, next to `agent` and `environment_id`. A session can be created without it; a request with only `agent`, `environment_id`, `async_tools` and a `budget` spend cap is one such case.

```json
{
  "agent": { "type": "agent", "id": "agent_abc123", "version": 1 },
  "environment_id": "env_abc123",
  "async_tools": { "type": "enabled" },
  "title": "Code review session"
}
```